Prompt caching bills a cache read as a percentage of base input price, and the percentage varies by Claude model. Claude Sonnet 5 is charged at 10%. Four models are at 5%: Claude Opus 5.6, Claude Opus 5.5, Claude Sonnet 5.6, and Claude Sonnet 5.5. Another four are at 2.5%: Claude Fable 5.2, Claude Mythos 5.2, Claude Fable 5.1, and Claude Mythos 5.1.